**How `<frontend_aesthetics>` is organized**

`<frontend_aesthetics>` names the XML tags around Anthropic's sample system prompt for frontend design, offered alongside its guidance on Claude Opus 4.5 and Claude Opus 4.6. The text begins by stating the problem to Claude outright:

```text
You tend to converge toward generic, "on distribution" outputs.
```

A "Focus on" list comes next, covering typography, color and theme, motion, and backgrounds. After that, a second list names generic AI-generated aesthetics to avoid.